**`client.beta.sessions.events` (Anthropic Python SDK)**

`client.beta.sessions.events` is the beta resource for the events of a Managed Agents session in the Anthropic Python SDK, and it has three methods. `send(session_id, **params)` POSTs to `/v1/sessions/{session_id}/events` and returns `BetaManagedAgentsSendSessionEvents`. `list(session_id, **params)` issues a GET on that path and returns `SyncPageCursor[BetaManagedAgentsSessionEvent]`. `stream(session_id, **params)` issues GET `/v1/sessions/{session_id}/events/stream` and returns `BetaManagedAgentsStreamSessionEvents`.

```python
# client: Anthropic Python SDK client; *_params: request parameters
client.beta.sessions.events.send(session_id, **send_params)
page = client.beta.sessions.events.list(session_id, **list_params)
stream = client.beta.sessions.events.stream(session_id, **stream_params)
```